Consider a product that gives customer A one workspace and customer B another, both in the same project on Claude Models on Google Cloud (Anthropic managed). Its backend holds an IAM role on the project, and that role reaches A's workspace and B's alike. Keeping the two customers separate thus comes down to the application's own code, which must send the correct workspace ID.